A company sells a translation service to law firms and shipping agencies, and all of its Claude traffic runs through Amazon Bedrock. The lead developer wants each request tied to the client that caused it, so she looks in Bedrock for a way to register those clients and finds nothing.

What she wants is a user profile: a record of one end customer, identified by a `uprof_` ID, that lets a safety enforcement action apply to that customer instead of the whole organization. Profiles are managed through the `/v1/user_profiles` endpoints, and Amazon Bedrock, Vertex AI and Microsoft Foundry don't have them. A profile can't be created on any of those three platforms.

She creates the profiles in a Claude API organization instead (for Bedrock and Vertex AI, one on Claude Platform on AWS also works), and links her AWS account to it before sending an ID.